**Anatomy of a request: reading one Agent Skills call argument by argument**

The Python call below asks Claude Opus 5.6, through the Messages API, to make a presentation. It relies on an Agent Skill, a set of task-specific instructions and files that Claude loads when relevant.

```python
response = client.messages.create(
    model="claude-opus-5-6", max_tokens=16000,
    container={"skills": [{"type": "anthropic", "skill_id": "pptx", "version": "latest"}]},
    tools=[{"type": "code_execution_20260521", "name": "code_execution"}],
    messages=[{"role": "user", "content": "Create a 3-slide presentation on X"}],
)
```

`model` and `max_tokens` are the usual settings, here `claude-opus-5-6` and 16000.

`container` holds a `skills` list, and that list determines which skills exist inside the execution container. The single entry names the type `anthropic`, the skill ID `pptx` and the version `latest`. Another pre-built skill uses the same three keys with a different `skill_id`. The parameter belongs on every request that uses skills.

`tools` supplies the code execution tool, with type `code_execution_20260521` and name `code_execution`. A skill does its work by running code in the container, which is why `container` cannot stand alone and why this tool is also required each time.

`messages` carries the task in plain language.

The finished deck is written inside the container. The response carries a file ID for each generated file, whether a `.pptx`, an `.xlsx` or another type, and the application passes that ID to the Files API to fetch the content:

```python
client.files.download(file_id)
```

A client that speaks HTTP directly makes the equivalent request, `GET /v1/files/{id}/content`.